The owner of a small job shop notices a request for quote flagged after the customer stopped replying. He worries that the flag means the job has been closed out and the chance to bid is gone.

It has not. In the rfq-to-quote skill of the Claude for Manufacturing plugin, "stale" is a visibility change, never a status change. The skill does not cancel, decline, close or no-bid an inquiry because a customer went quiet; it only brings the inquiry back in front of the estimator, with its provisional recommendation and open questions. Letting a request go quiet is how it joins the unbid book, and the unbid book is one of the chain's own metrics, owned by the `quote-build` skill.